**`client.Beta.Files` in the C# and Go SDKs**

`client.Beta.Files` is the beta Files API namespace in Anthropic's C# and Go SDKs, used for Files features that are in beta. Beta names are supplied in `Betas`. Its stable counterpart, for regular file calls, is `client.Files`.

| SDK | Stable | Beta | Stopped sending `files-api-2025-04-14` in |
| --- | --- | --- | --- |
| C# | `client.Files` | `client.Beta.Files` | 12.44.0 |
| Go | `client.Files` | `client.Beta.Files` | 1.68.0 |